# Worked example: reorganizing a memory store from a week of sessions

A team wants a memory store tidied using last week's sessions. The Claude API tool for this is a dream, an asynchronous job created with `POST /v1/dreams`. The endpoint is in beta (`anthropic-beta: dreaming-2026-04-21`), and the Dreams API is in research preview.

**Selecting sessions.** The team's log has 130 entries, but only 92 distinct session IDs. A dream's `session_ids` takes 1 to 100 IDs without duplicates, so the 92 fit in one request, provided each session is in the dream's workspace.

**Selecting the model.** The team uses the object form, where `id` is 1 to 256 characters. Someone suggests `"speed": "fast"`, which appears in the schema, but dreams accept only `"standard"`, the default. The chosen model does all of the dream's work.

**Writing guidance.** The optional `instructions` string, limited to 1 to 4,096 characters, steers how sessions are read and how the output store is organized.

The body, with `MODEL_ID` standing for a supported model and the ID list shortened:

```json
{
  "inputs": [
    {"type": "memory_store", "memory_store_id": "memstore_..."},
    {"type": "sessions", "session_ids": ["sesn_..."]}
  ],
  "model": {"id": "MODEL_ID", "speed": "standard"},
  "instructions": "Organize entries by feature area."
}
```

**Reading the response.** The session IDs come back in sorted order, and `model` is an object, which it would be even after a plain string request. `outputs` starts empty. Some time after the dream begins `running`, it holds one `memory_store_id`: a new store here, since the default `create_new` behavior applies. The team waits for `status` to reach `completed` before using it, because only then is the result complete. Had the dream failed or been canceled early, `outputs` could have stayed empty.